After patching a work item's metadata, a Claude API client can read its `state` (for example "queued") and the fields `created_at`, `acknowledged_at`, `started_at`, `latest_heartbeat_at`, `stop_requested_at` and `stopped_at` from the response. The example response also holds `id`, `environment_id`, `metadata`, `secret`, and a `data` object with its own `id` and `type` "session". The top-level `type` is "work". This shape is the `BetaSelfHostedWork` object from the beta Update Work Item endpoint.